The Dropbox plugin for Claude, according to its listing in the Claude plugin marketplace, respects the Dropbox permissions that a user already has. The listing states the limit plainly: Claude only works with files the user already has access to. Connecting the plugin therefore gives Claude a view bounded by that user's existing access, whether the task is searching, organizing, saving content, or creating links.